`monitoring_group` is the resource name in the Zoom Phone granular OAuth scopes that create, update and delete a monitoring group. The Zoom plugin's granular scopes reference in anthropics/knowledge-work-plugins lists these three:

```
phone:write:monitoring_group:admin
phone:update:monitoring_group:admin
phone:delete:monitoring_group:admin
```

The `write` scope goes with the "Create a monitoring group" endpoint, the `update` scope with "Update a monitoring group", and the `delete` scope with "Delete a monitoring group". Each also has a form ending in `:master` in place of `:admin`.